A product marketing team keeps its campaign work in Claude: long conversations about positioning, projects organized by launch, and uploaded briefs. Their team lead, Anika, hears that the company may start supplying its own encryption key for Claude, and she asks which parts of the team's work that key would actually protect.

The feature in question is the customer-managed encryption key (CMEK), a key that an organization provisions in its own AWS KMS, Google Cloud KMS, or Azure Key Vault. Anthropic uses it to encrypt certain data in Claude, such as a team's chats, projects, and files, which matches the three things Anika's team relies on. Those three are examples, and the full account of what is encrypted is on the "Customer-managed encryption keys" page in the Claude API Docs. CMEK is open to eligible organizations on Enterprise plans and the Claude Platform.